# How Claude Tag reaches PagerDuty

Claude Tag is the Claude product that people address as `@Claude` in a channel. An admin extends what it can reach by adding connectors, each of which links Claude to an outside service. The PagerDuty connector lets Claude read incidents and on-call schedules during incident work, and it does so in any channel where the connector is turned on.

Claude does not act as the person who mentions it. It connects to PagerDuty with a credential of its own, an API key that an admin saves in the connector's settings. When two engineers ask about the same incident in the same channel, both requests use that one credential rather than either engineer's login.

The connector works by calling PagerDuty's HTTP API. Two other kinds of integration are easy to confuse with it, and it is neither of them: it is not an MCP server, and it is not the personal claude.ai connector that a member may have set up.

Access to an API and knowledge of how to use it come from separate pieces. The connector supplies the access. The PagerDuty plugin, available from Anthropic's plugin marketplace, tells Claude how to call the API, so the two should be set up as a pair.

The component that attaches the key to PagerDuty requests is called the Agent Proxy. It injects the credential at the network boundary, which lies outside the sandbox.